**Q: I've worked in early drug discovery for years, and I had assumed the Open Targets Platform ranks targets using proprietary data. Is that how the Claude marketplace listing for the Open Targets plugin describes it?**

No, the listing points to public data. According to the Open Targets entry in the Claude marketplace, the Open Targets Platform works by "integrating publicly available datasets to build and score target-disease associations." Those associations are links between a target and a disease, and the platform both constructs them and assigns them scores. The same listing calls the platform a comprehensive tool and states its purpose as supporting the systematic identification and prioritisation of potential therapeutic drug targets.